**Q: We build our agents in Go on Microsoft's framework. I assumed the Arcjet plugin for Claude had nothing specific for us. Am I wrong?**

Yes, the plugin has a skill aimed at that stack. The Arcjet plugin in the Claude marketplace includes `integrate-arcjet-guard-agent-framework-go`, which integrates Arcjet Guard into Microsoft Agent Framework for Go, the project at github.com/microsoft/agent-framework-go. According to the listing, the skill wraps a `functool` or an MCP tool with `GuardTool`, and it guards every tool an agent can see. The plugin has a separate skill, `integrate-arcjet-guard-claude-agent-sdk-py`, for integrating Arcjet Guard into the Python Claude Agent SDK.